Verifying Claude Tag's Salesforce connector takes one request and one check. In a channel where the connector is on, start a new thread and send:

```text
@Claude list the five most recently modified Opportunities in Salesforce.
```

Then open Salesforce Setup and look at the login history of the integration user, the dedicated account set as the connected app's run-as user. The history confirms that the call landed under that user.